# Checklist: will your request params work with tool runner compaction in Go?

Use this list before adding `CompactBeforeNextTurn()` to an Anthropic Go SDK tool runner, the helper that loops between Claude and your tools. The method schedules a compaction that swaps the message history for a summary, and it requires the `compact-2026-09-04` beta in `Betas`.

**1. Choose the config.** The method accepts what the `Compaction` field of `BetaMessageNewParams` accepts. An empty value gives `{"type": "summarize"}`, and `OfSummarize` lets you add instructions.

```go
// default summary
runner.CompactBeforeNextTurn(anthropic.BetaCompactionConfigUnionParam{})

// summary with instructions
runner.CompactBeforeNextTurn(anthropic.BetaCompactionConfigUnionParam{
	OfSummarize: &anthropic.BetaSummarizeCompactionParam{
		Instructions: anthropic.String("Keep the page URLs found so far."),
	},
})
```

**2. Know which params sit out one request.** These cannot accompany `Compaction` at the API, so the runner withholds them from the compaction request and sends them again afterwards:

- `ContextManagement`
- `StopSequences`
- `ToolChoice` when it forces tool use (`any` or `tool`)
- the output format, whether set by `OutputConfig.Format` or `OutputFormat`, plus `OutputConfig.Format` on each `Fallbacks` entry

**3. Check for a competing compaction edit.** One kind of `ContextManagement` content blocks the feature. If it includes a `compact_20260112` edit, the runner does not send the scheduled compaction. The following `NextMessage()` or `NextStreaming()` call gives an error, and the pending compaction is lost.

**4. Handle both failure modes.** When the API responds without a summary, the runner writes a warning to stderr and leaves the history untouched. When the compaction request fails outright, your code gets the error and no automatic retry follows, so a program that carries on has to schedule the compaction again with `CompactBeforeNextTurn()`.